**Q: Which legal tools can Claude hook into?**

Claude reaches them through connectors, which give it access to tools your team already uses. Four that suit legal work:

- **Microsoft 365:** agreements and memos in SharePoint or OneDrive.
- **iManage:** the same kinds of documents, if your team files them by matter in iManage.
- **Ironclad:** signed agreements, so Claude can find the NDA you already have with a company.
- **Docusign:** agreements your team has sent or signed in Docusign.

The Claude for legal collection lists more connectors, including NetDocuments. Connect your document system first, and then the tool that holds your signed agreements.